**The `ctx: Context` parameter in the MCP Python SDK**

`ctx: Context` is the parameter that gives a tool in the MCP Python SDK a way to send progress updates, the short messages that say how far along the tool is. `Context` is imported from `mcp.server.mcpserver`. You can change the name `ctx`, but the type must be `Context`. Claude doesn't have to supply a value for this parameter when it calls the tool, since the SDK fills it in.

```python
from mcp.server.mcpserver import Context

@mcp.tool()
async def install_on_tablets(version: str, ctx: Context) -> str:
    ...
```